How does the loop know when to stop, and what should it remember? A developer prototyping a 3D-printing shop's order-script fixer has guessed at both: he halts after five rounds and rebuilds each reply by hand from the tool requests.

A Claude Fable 5.1 tool loop has direct answers. The assistant turn returns to the history exactly as the Claude API delivered it, thinking blocks included. The loop continues while `response.stop_reason` is `"tool_use"` and ends on any other value. In the Anthropic Python SDK:

```python
messages.append({"role": "assistant", "content": response.content})
if response.stop_reason != "tool_use":
    break
```

Passing `response.content` whole keeps every block. The append comes before the check, so the final reply is recorded too. When the stop reason is `"tool_use"`, the code runs the requested tools and sends their results as the next user message.